**Handover letter: the research assistant that reasons between tool calls**

Hello, and welcome to the project. You are inheriting an assistant built on the Messages API with Claude Opus 5.6 and adaptive thinking, where Claude determines how much reasoning a request needs. Three things will help you maintain it.

First, never filter the assistant's turns. With adaptive thinking and tools, Claude can reason around a single tool call or a series of them, and it can keep that reasoning in the next turn. That continuity depends on our code passing the thinking blocks back properly. In the Python SDK we append the full content of each response:

```python
messages.append({"role": "assistant", "content": response.content})
```

Here `response` is the result of `client.messages.create(...)`. The blocks go back unchanged, empty ones too, and they are mandatory when we return tool results.

Second, budget for what those blocks cost. Thinking counts against the context window, and earlier blocks are counted as input. Claude models differ in which earlier blocks they keep, so revisit this if you replace Opus 5.6. Some changes also invalidate the prompt cache. Switching the thinking type between requests is one of them, since it makes cached messages miss.

Third, there has been talk of rebuilding the assistant in Managed Agents. If you pursue that, thinking is listed for both the Messages API and Managed Agents, with all models, on exactly three platforms: the Claude API, Claude Platform on AWS and Claude Models on Google Cloud (Anthropic managed). We run on the Claude API today, so both routes are open to you.